# Decision guide: picking a logs backend for Cowork events

An organization on a Team or Enterprise plan can export Cowork activity as OpenTelemetry (OTel) events. The logs backend that receives them determines the types of analysis available, so start from the questions you expect to ask.

| You want to | Backend type | Examples |
| - | - | - |
| Run full-text search and log analysis | Log aggregation system | Elasticsearch, Loki |
| Analyze structured events and run complex queries | Columnar store | ClickHouse |
| Use advanced querying, visualization, and alerting | Observability platform | Honeycomb, Datadog |

Tool usage analysis makes a good test case. Cowork's tool result events can be analyzed for the most frequently used tools, success rates, average execution times, and error patterns. Ranking tools by frequency or computing a success rate per tool is structured analysis, which fits a columnar store. Searching failures for a recurring phrase fits a log aggregation system. Charting success rates and alerting on them fits an observability platform.

Before choosing a backend for text search, confirm that the text will be exported. Content capture settings decide which content Cowork events carry beyond metadata, and the `toolDetails` category covers most tool-related text:

* the arguments a tool was called with, in `tool_input` and `tool_parameters`, such as shell commands, file paths, URLs, and search patterns
* the text of a failed tool's error message, in `error` on the tool result event
* the rule name given by the Auto mode classifier, in `classifier_category` on the tool decision event

A team that plans to search tool error messages in Elasticsearch or Loki should include `toolDetails` in content capture.